Two commands check a macOS or Linux machine for npm-based copies of Claude Code. The first looks for a legacy local npm install in `~/.claude/local/`, and `No such file or directory` means nothing is installed at that location:

```bash
ls -la ~/.claude/local/
```

The second checks for an npm global install of the `@anthropic-ai/claude-code` package:

```bash
npm -g ls @anthropic-ai/claude-code 2>/dev/null
```

Both belong to the search for conflicting installations, which can cause version mismatches or unexpected behavior.